Requests that read mostly from the cache can be rejected in a Claude API workspace although the organization's limit is not exhausted. One cause is a workspace limit that counts cache reads. On current models the organization's input-token limit is usually of the type `input_tokens_per_minute_cache_aware`, which ignores those reads, so the workspace limit can fill first. The workspace limiter type that behaves this way is `input_tokens_per_minute`, configured through the beta Set Workspace Rate Limits endpoint.